**The `/code-review` command from Anthropic's Code Review Plugin keeps flagging things that aren't actually bugs. What can I do about it?**

The plugin, which lives in the claude-plugins-official repository, scores every issue from 0 to 100 for confidence and drops anything under a threshold. Its README says the default threshold of 80 already filters most false positives, and it offers two pieces of advice for the ones that get through. First, make your CLAUDE.md, the guideline file that the review agents check changes against, more specific about what matters in your repository. Second, look at the flagged issue again and consider whether it is in fact valid before you dismiss it.